**Q: Can claude-tag-oncall help with badly written alert rules, or with alerts that everyone ignored?**

It covers both through alerts monitoring, the part of the `incident-investigate` skill that sorts alerts in a team's Slack monitoring channel. For bad alert rules, Claude drafts fixes for a person, and it does so only where team policy allows. The output is a draft handed to a human. For ignored alerts, the claude-tag-oncall plugin offers a scheduled morning review of alerts nobody answered. That review is optional, so a team chooses whether to have it.